**Changing the agent's setup mid-job**

An operator of a real estate listings site wants to adjust the agent's configuration and raise its spending cap in one request while it rewrites thousands of property descriptions. The request fails, and the cap stays unchanged too.

The rewrite is a workflow run in Claude Managed Agents (beta), the background execution of a program that the agent wrote. While any run is open, even a paused one, updating the session's `agent` returns 400 with `error.details.error_code: "workflow_run_open"`. A request that also carries other fields, such as `budget`, is rejected whole, so the budget change shouldn't travel with `agent`.

To change `agent`, wait until every run has its `workflow_run.status_ended`, or ask the agent to stop its runs. Updating the underlying agent is still accepted in the meantime, but the session keeps its own copy.